**How to choose a home for hill-climb results when an eval already exists**

Many teams reach `/claude-api hillclimb` with an eval runner and a results folder already in place. The workflow improves a Claude-powered app by repeatedly running a fixed eval, reading failures and changing code. These steps settle where its output goes.

1. **Plan for persistence.** The loop spans several rounds and possibly several sessions. State therefore belongs on disk, where an interruption does not erase it and the user can look back through the history.

2. **Check the existing output.** A results directory and file layout from an earlier eval should be kept, on one condition. Every run must produce the per-case data: the full transcript, `model`, `usage` and the grade dict, all from the same model call.

3. **Starting fresh, create a working directory.** `.claude/hillclimb/<flow-name>/` is a reasonable default location, and any other place that fits the repo is acceptable.

4. **Copy the default layout's names exactly.** The location is flexible, but the names inside are not. The report generator reads this tree directly, which makes its file names and field names an exact contract. `results.jsonl` cannot casually become `results.json`.

5. **Fill `baseline/` with the starting run.** It needs three things:
   - `results.jsonl`, with one JSON object per case and rep (a rep is one repetition of a case)
   - `summary.json`, the per-variant header
   - `traces/<id>_rep<k>.json`, the full transcript, one file per rep

6. **Save traces for all cases.** Both train and test cases get trace files. The restriction comes later: the analyzer that proposes changes is handed only the train ones.